**How to run a stripped-down Managed Agents session from an existing agent**

Claude Managed Agents accepts three kinds of value for `agent` at session creation: a string ID for the latest version, a `{"type": "agent", "id": ..., "version": ...}` object for a pinned version, and an `agent_with_overrides` object that alters the configuration for that session alone. Removing parts of an agent calls for the third.

**1. Begin with a simple override.** This Python SDK call clears the system prompt and substitutes the model:

```python
session = client.beta.sessions.create(
    agent={
        "type": "agent_with_overrides",
        "id": agent.id,
        "model": "claude-opus-5-6",
        "system": None,
    },
    environment_id=environment_id,
)
```

**2. Decide each field's state.** An absent field is inherited from the referenced agent version. `null`, or `[]` for a list, clears it. Any value replaces the agent's setting completely. `system` and `skills` clear freely, whereas `model`, `tools` and `mcp_servers` carry exceptions, and `model` never clears.

**3. Check skills before clearing `tools`.** Skills require the `read` tool. If the session ends up with any skills, including inherited ones, clearing `tools` yields a 400 error.

**4. Check tools before clearing `mcp_servers`.** An `mcp_toolset` is a `tools` entry that references an MCP server. While one still points at a server of the agent, clearing `mcp_servers` yields a 400 error. Send a `tools` override without those entries in the same request.

**5. Consider the inference geo.** Since step 1 overrides `model` without `inference_geo`, any pin on the agent is cleared for this session, and the workspace's default inference geo applies. A value supplied inside the `model` override is applied, subject to validation against the workspace's `allowed_inference_geos` at session create.